`CLAUDE_AGENT_SDK_SKIP_VERSION_CHECK` is an environment variable that version 0.1.4 of the Claude Agent SDK for Python added. Setting it skips the minimum version validation that runs when the SDK connects to Claude Code. Its use was recommended only when Claude Code 2.0.0 or higher is already installed, because some functionality may break with an older version.